**One paragraph in the prompt for a flaky-test investigator**

An engineering team runs Claude Opus 5.5 at higher effort to chase intermittent failures in its build pipeline. Each investigation reads dozens of log files, and the chat channel that should narrate the hunt stays nearly blank.

Both conditions work against narration: Claude Opus 5.5 writes fewer progress updates, the short notes it places before tool calls, at higher effort and in long tool-call chains. A documented remedy on the Claude API is to ask for them in the system prompt, for example:

```text
Before opening each new log, write a brief note on what you found and what you are checking next.
```

Progress updates are in beta. The team needs `display: "updates"` with the `thinking-display-updates-2026-08-18` beta to get text that is clearly an update; the default `"omitted"` returns empty blocks. Claude may still skip some notes, and the returned text is a summary of each one.